A game studio's dialogue generator runs on Claude Sonnet 5.6 through the Messages API. Its configuration names a Sonnet model in two other places: as a second model to consult for advice, and as a backup. The developer is moving the main model to Claude Opus 5.6.

Much stays the same. Thinking and tool choice settings carry over from Claude Sonnet 5.6, and the default effort on both models is `medium`.

Two items need attention. The developer should check the Claude Opus 5.6 data retention requirement, and replace any Sonnet model named as an advisor or a fallback. Both extra configuration entries fall under that rule. With Claude Opus 5.6, the advisor tool (beta) needs a supported advisor: the API rejects Sonnet models, Haiku models and Opus models before Claude Opus 5.